**I'm building Console links for Claude Managed Agents sessions. Which field of the create response holds the workspace for the URL?**

None of them does. The session object returned by `client.beta.sessions.create()` carries no workspace field, so the `{workspace}` part of `https://platform.claude.com/workspaces/{workspace}/agents/sessions/{session.id}` has to come from you. It means the workspace that your API key belongs to.

If that is the organization's Default workspace, the literal word `default` works. For every other workspace, substitute its ID: copy it from the Console URL bar, or keep it as a config value beside the API key. A `default` link to a session in another workspace lands on a "Session not found" page. The **Search workspaces** button there locates the session, but nothing redirects automatically.